Adding Claude to an artifact, such as a custom interactive page that Claude built, lets people use Claude inside that artifact. The request is made in the conversation by asking to add Claude to the artifact, and there is nothing to set up. Each person's use counts toward their own plan, in the same way as any other message they send.